Half of a wedding planner app stopped working at the end of October 2025. The toast-writing feature, which named a Claude Sonnet 3.5 model, returned an error on every call, while the seating chart feature, built on Claude Sonnet 3.7, had not been cut off by the same change. The developer suspected a bad API key.

The model names explain the split. On October 28, 2025, Anthropic retired the Claude Sonnet 3.5 models, and all requests to them began returning an error. Retrying could not help, so the toast feature needed a different model, such as Claude Sonnet 4.5, which had launched on September 29, 2025. On the same October 28 date, Anthropic announced the deprecation of Claude Sonnet 3.7. That was a deprecation announcement rather than a retirement, and it gave the developer reason to plan moving the seating chart feature too.